Ingrid's director has handed her a single name, a shipping company the firm has wanted as a customer for years, and asked for a plan before anyone sends a message. She also wants to avoid spending two quarters on an account that was never going to buy.

The `pursuit-plan` skill in the Humantic AI plugin for Claude is designed for that stage. It takes one named target account and lays out how to pursue it before the first touch, meaning before any contact is made. The plan addresses five questions: why now, who has to move, what the way in is, what the first three touches should be, and when to walk away. The last item speaks to Ingrid's fear of chasing too long. She names the shipping company to Claude and asks for a pursuit plan.